**Telling a Plugin ID from a version ID**

The prefix shows which object an identifier names in the Claude API's Plugins API, a Claude Enterprise-only API that Claude Console organizations and organizations with HIPAA readiness enabled cannot use. A value such as `plugin_01JyHfbRkZvD1gW7oTqXc3Ne` names a Plugin and belongs in the path `/v1/organizations/plugins/{plugin_id}/versions`. A value such as `pluginver_01KaZmQpRsTuVwXyZ2b4c6d8` names one version of a Plugin. Both appear in a sample Create Plugin Version response, where the `plugin_` value fills the `plugin_id` field and the `pluginver_` value fills the `id` field.